**When an issuer address doesn't match the token endpoint in Claude Tag**

Suppose an admin connecting an authorization server in Claude Tag enters `https://auth.example.com/oauth2/token` as the token endpoint, then types an issuer address on another host, or one that isn't HTTPS. The **Federated agent access** page rejects it with "The issuer URL must be an https URL on the same host as the token endpoint. Leave it empty to use the token endpoint as the audience." Emptying the **Issuer URL** field resolves the problem, and so does replacing the value with the server's HTTPS issuer identifier on `auth.example.com`.